**Question:** A teammate says that any token with `org:admin` works for Claude's organization webhooks endpoints. Is the scope really the only thing that matters?

**Answer:** The scope is necessary, but there is a second condition. On Claude Platform, the organization webhooks endpoints accept an access token that carries the `org:admin` scope only if that token is scoped to the default workspace or to no workspace. A token tied to some other workspace doesn't qualify.

An `org:admin` token is a short-lived credential for managing a Claude Console organization. To get one with no workspace scope, sign in through the `ant` CLI with `--scope "org:admin"` where you would otherwise pass `--admin`, and use a separate profile name such as `webhooks`.